**Where PHI can't appear in a schema-based Claude request**

Protected health information (PHI) has to stay out of the JSON schema definition in a Claude Messages API request, even for an organization with HIPAA readiness enabled. The schema is the one part that gets cached, for as long as 24 hours after it was last used. This restriction accompanies structured outputs, a feature that is otherwise marked "Yes" for HIPAA eligibility on `/v1/messages`.